Rula's listing on the Claude marketplace says that users of its connector can choose from 22,000+ providers with diverse backgrounds and specialties. The choice covers people looking for therapy as well as people looking for mental health medication-management options. The provider count is Rula's own figure, and the listing adds that availability varies by location and insurance. The Rula Connector is not for use in emergencies.